`parseVTT` is the simple parser in the Zoom plugin's Recording & Transcription guide for the WebVTT (VTT) transcript file, which the guide says comes with the `recording.completed` webhook. It splits the content into lines. A line containing `-->` opens a cue with `start` and `end` times, non-empty lines after it join the cue's text, and a blank line closes the cue.

```javascript
function parseVTT(vttContent) {
  const lines = vttContent.split('\n');
  const cues = [];
  let currentCue = null;

  for (const line of lines) {
    if (line.includes('-->')) {
      const [start, end] = line.split(' --> ');
      currentCue = { start, end, text: '' };
    } else if (currentCue && line.trim()) {
      currentCue.text += line + ' ';
    } else if (currentCue && !line.trim()) {
      cues.push(currentCue);
      currentCue = null;
    }
  }

  return cues;
}
```